A number theory postdoc has a conjecture she has been stuck on for months, and she wants Claude Code to attack it for hours with many sub-agents while she teaches. She also expects that her laptop may shut down partway.

The siege skill of the math-proof plugin for Claude Code fits this. It runs rounds in which a judge sub-agent writes questions and worker sub-agents answer them. Its usage line is:

```
/math-proof:siege [NAME=value …] <problem statement, or the path of a file holding it>
```

Optional settings come first, and then she either types the problem in full or gives the path of a file that contains it. If the run stops, no separate resume command is involved. She gives the original line again in the same directory, and the stopped run is resumed.